**The npm lockfile form: `command` and `args`**

The npm lockfile form pins packages for an MCP server in a Claude plugin directory plugin from an organization with Verified status. Set `command` to `npx` and start `args` with `-y` and the exact version:

```json
{
  "mcpServers": {
    "my-server": {
      "command": "npx",
      "args": ["-y", "<package>@1.2.3"]
    }
  }
}
```

No shell such as `cmd /c` and no other `npx` option is allowed. Start the server's own package, not a script runner such as `tsx` or `zx`. This form doesn't cover an LSP server.